# Code review: porting retrieved passages from the Messages API to Managed Agents

**Change under review.** A support bot on the Claude API is moving from the Messages API to Managed Agents. It grounds its answers with `search_result` blocks, which wrap a developer's own text together with a source and a title. The patch puts this block into a `user.message` event:

```json
{
  "type": "search_result",
  "source": "https://example.com/returns",
  "title": "Returns policy",
  "content": [{ "type": "text", "text": "Items can be returned within the stated window." }]
}
```

**Comment 1: platform is fine.** The Claude API offers search results through both the Messages API and Managed Agents for all models. Claude Platform on AWS and Claude Models on Google Cloud (Anthropic managed) offer the same pair.

**Comment 2: wrong location.** The old code could place this block directly in a user message because the Messages API accepts it there as well as inside a tool result. Managed Agents takes it only in a tool result. Remove it from `user.message` and return it in a tool result such as a `user.custom_tool_result` event.

**Comment 3: missing field.** Managed Agents requires `citations` on each block, with `enabled` set to `true`:

```json
{
  "type": "search_result",
  "source": "https://example.com/returns",
  "title": "Returns policy",
  "content": [{ "type": "text", "text": "Items can be returned within the stated window." }],
  "citations": { "enabled": true }
}
```

**Comment 4: the footnote renderer.** The interface still looks for citations in each reply. Managed Agents leaves citations out of `agent.message` events even when the setting is on, so that component will have none to read from those events.